**Q: If I raise `limit` on the Claude Compliance API's remote session list, will the messages come back inline so I can skip extra requests?**

No. `GET /v1/compliance/apps/sessions/remote` returns session metadata only, whatever the page size. A transcript, meaning the user prompts, assistant responses, and tool calls and results, comes from a separate call for each session:

```
GET /v1/compliance/apps/sessions/remote/{session_id}/messages
```

Plan your request volume around that. Both calls count against the shared Compliance API rate limit and also against a second request budget specific to these two endpoints. They are available only to Claude Enterprise organizations, with coverage of some products in beta, and they need a Compliance Access Key with the `read:compliance_user_data` scope. An Admin API key gets 403 Forbidden.